Retiring an agent in Claude Managed Agents (beta) need not interrupt work in progress. One operation blocks new sessions from referencing the agent, freezes it as read-only, and lets its existing sessions keep going. The step cannot be reversed, so a team that still expects to start sessions from that agent should not take it. This permanent action is archiving, requested with `POST /v1/agents/{agent_id}/archive` (ArchiveAgent).